A new hire at a furniture-assembly instructions company is handed a one-line ticket: scope the work for passing Claude's safeguards option on to manufacturers who use the product. The option is Enterprise Frontier Safeguards (EFS), and the manufacturers are end customers, the term for a company's own customers.

The requirements for offering EFS fall into three areas: which end customers can be served, how many user profiles are needed, and which organization serves them. The first two depend on whether each offering is classified as promptable or non-promptable, so the engineer starts by noting the classification of every offering. The third applies to both kinds: an external organization separate from the internal one, or a separate project on Claude Models on Google Cloud (Google managed) or a separate account on Amazon Bedrock. Zero data retention (ZDR) has a different starting point, which is checking which end customers are eligible.